A furniture retailer needs a description written for each item in its catalog. The developer's script calls Claude once per product in a long loop, and she would rather hand over the whole set in one submission.

Message Batches, the Claude API's batch processing feature, fits this. The Anthropic TypeScript SDK exposes it under `client.messages.batches`. A batch takes a `requests` array, and each object has a `custom_id` identifier plus `params`. Those `params` are exactly the same as in a standard Messages API request, so the bodies from her loop carry over:

```typescript
const client = new Anthropic();

const batch = await client.messages.batches.create({
  requests: [
    {
      custom_id: "oak-table",
      params: {
        model: "claude-opus-5-6",
        max_tokens: 1024,
        messages: [{ role: "user", content: "Describe an oak dining table" }]
      }
    },
    {
      custom_id: "linen-sofa",
      params: {
        model: "claude-opus-5-6",
        max_tokens: 1024,
        messages: [{ role: "user", content: "Describe a linen sofa" }]
      }
    }
  ]
});
```